**Are the endpoints for tagging claude.ai projects generally available yet, or do I need a special header?**

They are still in beta. The project tag endpoints, which let you set tags on claude.ai projects with an Admin API key, use this beta header value:

```
ce-project-tags-2026-10-09
```

Copy the value exactly as written, including the `ce-` prefix and the date at the end. Keep in mind that the beta header and the project ID are separate concerns: the header belongs to the project tags beta as a whole, while each project that you want to tag has an ID that you have to look up, for example through a CSV export from claude.ai.